# Briefing for lab administrators: Claude Team plan for scientists

**Subject.** Anthropic's Claude Team plan for scientists gives verified research groups a Claude Team subscription at promotional pricing with limited availability.

**Availability by field.** Anthropic posted a notice on the program page that promotional pricing had reached capacity for labs in these fields:

- Computer Science
- AI/ML
- Data Science and Informatics
- Software, Computer and Electrical Engineering

Labs in those areas were encouraged to check back soon while Anthropic continues updating the program.

**Keeping promotional seats.** Anthropic wants these seats to go to active researchers. When a group has had no activity for 90 days, Anthropic may move it back to standard Team pricing. It says it will email the admin before that happens.

**Research data.** By Anthropic's account, conversations, uploaded files and research data on this plan are not used to train Claude. The company names unpublished findings, grant drafts and proprietary datasets as material that stays private. Data retention policies for the team can be configured by its admins.

**Reported experience.** Among the testimonials that Anthropic publishes for the plan, one comes from a customer at an academic research group. That customer said "I figured out how to do [insert X] with Claude" had become a frequent refrain in team discussions, and credited Claude with enabling the group to gain new skills and finish analysis tasks far more quickly.